The customer-managed encryption key of a Claude Enterprise organization encrypts plugin version files and five version fields, and restoring it after a period of unavailability returns the Plugins API to normal. `display_name`, `description`, `manifest_version`, `release_notes`, and `components` stop being replaced by `null`. Archive downloads, creates, version creates, and served-version changes stop returning `400` with `cmek_key_disabled` or `cmek_key_network_blocked`. Deletes of plugins in the library marketplace are no longer blocked by the missing key.